**Q: I've used the media stream in the Zoom Video SDK for Web for video, audio and sharing. Is there anything else on it?**

The Zoom plugin's navigation guide shows four more groups on the `Stream` from `client.getMediaStream()`. Annotation functions are `startAnnotation`, `stopAnnotation`, `getAnnotationController` and `canDoAnnotation`. Processor functions, used for custom effects, are `createProcessor(params)`, `addProcessor`, `removeProcessor` and the checks `isSupportVideoProcessor`, `isSupportAudioProcessor` and `isSupportShareProcessor`. PTZ camera control consists of `controlCamera(option)` along with `requestFarEndCameraControl`, `approveFarEndCameraControl` and `declineFarEndCameraControl`, each of which takes a `userId`. Phone functions are `inviteByPhone(country, phone, name)`, `cancelInviteByPhone`, `hangup()` and `isSupportPhoneFeature()`.